A garden-planning app sends Claude two big chunks: a regional plant catalog reused throughout the afternoon, and notes on the current user's yard that matter only for a few minutes. The developer wants one stored longer than the other.

Prompt caching on the Claude Messages API allows both lifetimes (TTLs) in a single request, with one ordering rule: longer TTLs come first, so a 1-hour cache entry must appear before any 5-minute entries. In Python, the catalog leads:

```python
client = anthropic.Anthropic()

response = client.messages.create(
    model="claude-opus-5-6",
    max_tokens=1024,
    system=[
        {
            "type": "text",
            "text": "Regional plant catalog...",
            "cache_control": {"type": "ephemeral", "ttl": "1h"},
        },
        {
            "type": "text",
            "text": "Notes on this user's yard...",
            "cache_control": {"type": "ephemeral"},
        },
    ],
    messages=[{"role": "user", "content": "What grows well by the fence?"}],
)
```

Putting the yard notes ahead of the catalog would break the rule. The 1-hour duration costs extra.